**An unlink sent with an empty body or the wrong kind of ID**

Posting to `POST /v1/user_profiles/{id}/unlink` without naming the app earns a `400`. So does naming it with the wrong identifier, for example a connection ID (`ocon_…`) where the app's client ID, such as `clid_01ABcDeFgHiJkLmNoPqRsTuV`, belongs. The format rule extends to the status check at `GET /v1/user_profiles/{id}`, which answers `400` to a value that isn't shaped like a client ID. Both calls belong to Linked billing, a Beta Service in Claude Platform OAuth, and the parameter to inspect is `oauth_app_id`.